SDK toolsets are what the Anthropic Python SDK uses to run two of Claude's tools: the browser use tool and the computer use tool. Either tool can be run from a Python application through them. Anthropic explains the setup in its guide titled "Browser and computer use with the SDK toolsets," which is the reference to follow for both tools.